Custom visuals in Claude are ephemeral by default. Each diagram, chart or interactive visual lives inline as part of Claude's response and isn't saved separately when the conversation moves on. They are closer to a whiteboard sketch than to a finished file. Nothing saves them automatically, so keeping one takes a deliberate step: Copy as image, Download, or Save as artifact. The feature is in beta on web and desktop, in chat and Cowork.